**What URL do I hit to push messages into a Managed Agents session on Amazon Bedrock, and is there a batch limit?**

Use the beta Send Events endpoint, `POST /anthropic/v1/sessions/{session_id}/events`, with your session's ID in the `session_id` path parameter. The `anthropic-version` and `anthropic-beta` headers are optional. The body holds an `events` array with a maximum of 1000 events, and the session applies them in the order you list them. This request answers an MCP elicitation:

```bash
curl https://bedrock.$AWS_REGION.amazonaws.com/anthropic/v1/sessions/$SESSION_ID/events \
    -H 'Content-Type: application/json' \
    -H 'anthropic-version: 2026-10-21' \
    -H 'anthropic-beta: managed-agents-2026-04-01' \
    --aws-sigv4 "aws:amz:$AWS_REGION:bedrock" \
    --user "$AWS_ACCESS_KEY_ID:$AWS_SECRET_ACCESS_KEY" \
    -H "x-amz-security-token: $AWS_SESSION_TOKEN" \
    -d '{"events": [{"type": "user.mcp_elicitation_response", "mcp_elicitation_id": "sevt_example", "response": {"type": "accept"}}]}'
```

Replace `sevt_example` with a real event id from your session.